Claude's computer use tool, which operates a desktop through screenshots and mouse and keyboard actions, has latency as a known limitation. In human-AI interactions it might be too slow compared with a person performing the same actions directly. It fits best where speed isn't critical and the environment is trusted. Background information gathering and automated software testing are two examples of such work.